**We're on Team and leadership wants Chat and Cowork unified to stay off for now. Can our scientists still try Claude Science?**

Yes, with a smaller feature set. Claude Science (beta) is at its best when **Chat and Cowork unified** is enabled, but Team and Enterprise organizations that leave it off can use Claude Science inside Cowork tasks running on each member's own computer. Cowork tasks in the cloud won't run it. The Cowork route is unavailable in two cases: when HIPAA compliance is enabled for the organization, and when a customer-managed encryption key protects only some of its workspaces. If a customer-managed key spans the entire organization, there are further steps and limits to review before setting it up.